**Questions and answers about Keyword Research by Markifact, a Claude marketplace plugin**

*I do a bit of SEO for a small site and spend most of my day in Claude already. Is there anything that lets me do keyword research without leaving it?*

Yes. The Claude marketplace lists a plugin called Keyword Research by Markifact, and its stated purpose is to let you research keywords in Claude. The work is done through Markifact's Keyword Research MCP, which is the component that fetches keyword data and brings it into Claude. Markifact's listing opens with the line "Research keywords in Claude," and the plugin is built around that task.

*Does the Markifact keyword plugin only use Google's data?*

No. According to Markifact's listing, the Keyword Research MCP behind the Keyword Research by Markifact plugin for Claude can draw on five providers: Google Ads Keyword Planner, Microsoft Ads, Semrush, Ahrefs or DataForSEO. Google Ads Keyword Planner is one of them, but the other four are listed alongside it. From these providers it pulls search volume, CPC (cost per click), difficulty, intent and keyword ideas.

*I've run paid search campaigns for years. Am I right that Markifact's Claude plugin goes beyond volume and CPC numbers and can show me what my competitors are targeting?*

That's correct. Markifact describes its Keyword Research MCP, which powers the Keyword Research by Markifact plugin in the Claude marketplace, as finding the keywords that competitors rank on and the keywords that they bid on. In addition to metrics such as search volume, CPC and difficulty, the listing says that the MCP adds Google Trends and live search results to the keyword research you do in Claude.